**Four prefixes, mostly admin: how Navan's Claude tools are named**

A tool name such as `expense___manager_updateTransaction` or `company___user_getHrAttributes` opens with a prefix before the operation is named. Four such prefixes, `company___user_`, `expense___admin_`, `expense___manager_` and `expense___user_`, account for every tool shown in the Claude marketplace listing for the Navan plugin, which gives access to Navan financial and travel data. The groups are uneven in size, since `expense___admin_` tools form the majority of the list.